While extending a farm-supply retailer's product Q&A service, a developer finds that it calls Claude through `bedrock-runtime` on Amazon Bedrock. A snippet from a colleague creates an `AnthropicBedrockMantle` client, and he is about to paste it in.

The snippet belongs to a different integration. The `bedrock-runtime` route is the legacy Amazon Bedrock integration for Claude, and its SDK client is `AnthropicBedrock`. As long as the service stays on that route, `AnthropicBedrock` is the client to use, in the form documented for his language.

The legacy integration offers both global and regional endpoints, so he notes which kind the service is configured for. It also does not support some features, and he compares his planned additions with that list first. The list, the endpoints and the model IDs are at `https://platform.claude.com/docs/en/build-with-claude/claude-on-amazon-bedrock-legacy.md`.